In a photo-critique app, the developer rebuilds Claude's last reply as a plain string before carrying it past a summary. That flattens the reply and throws away its tool calls.

Filtering by block type is the better approach when keeping recent turns after threshold compaction, the Messages API beta in which a `compaction` block holds a summary of older context. This Python removes only the reasoning blocks:

```python
preserved_messages = [
    {
        **message,
        "content": [
            block
            for block in message["content"]
            if block.type not in ("thinking", "redacted_thinking")
        ],
    }
    if message["role"] == "assistant"
    else message
    for message in messages[-3:]
]
preserved_messages = [
    message for message in preserved_messages if message["content"]
]
```

Text and tool blocks pass through as they were, and so do user messages. The second list drops an assistant turn that has nothing left. Thinking blocks are removed because, on models with preserved thinking, they fail the prefix check once a summary replaces the history, which can cause a 400 error.